**Q: What errors should I handle when creating a federation issuer through the Claude API?**

Create Federation Issuer (`POST https://api.anthropic.com/v1/organizations/federation_issuers`, a beta endpoint) registers an OIDC issuer that Anthropic will trust for workload identity federation in your organization. It has one endpoint-specific error code, `sandbox_egress_restricted`, which arrives with HTTP status 403 and appears in `error.details.error_code` in the response body.

Your handler should also cover the general HTTP errors, since any Claude API method can return those. One more case concerns the `name` field. It must be unique within the organization, and submitting a duplicate name returns 409.